**New here. What does a "usage limit" in Claude actually limit?**

Picture it as a conversation budget. A Claude usage limit sets how many messages you can send to Claude, or how long you can keep working with Claude Code, within a given period of time. Once the budget is spent, you have to wait for the limit to reset before continuing. It differs from a length limit, which is about how much content fits into one chat's context window (the information Claude can work with at once). A usage limit is tied to a stretch of time and a reset, and it covers Claude Code work as well as chat messages.